Planning documents for a museum's collection assistant put everything on Claude Managed Agents, including one step in which Claude opens a desktop cataloging program, clicks through a record and types an updated shelf location.

That step needs a different home. Desktop control by screenshot, mouse and keyboard comes from the computer use tool on Claude Platform, and the computer use tool isn't currently available in Claude Managed Agents.

The cataloging step can be built on the Messages API instead. The developer adds `{"type": "computer_toolset_20260801"}` to the request's `tools` array, which needs no beta header. Because computer use is a client toolset, the museum's application executes every call in an environment it controls, returns a `tool_result` block for each `tool_use` block, and calls the API again to continue the task.